**Reviewing which connectors have been requested**

An organization that wants to review its Connector Requests, beginning with the one requested most recently, can do so in the beta Claude API through List Connector Requests, at `GET /v1/organizations/connector_requests`. When only one directory connector matters, the request is looked up by that connector's identifier:

```
GET /v1/organizations/connector_requests/{directory_connector_id}
```

This narrower call is named Get Connector Request, and it returns the organization's Connector Request for that directory connector.